**My understanding is that Anthropic pulls a federation issuer's signing keys on its own in the background, and there's some status object showing whether that's working. Have I got that right?**

That's correct. Anthropic periodically fetches the issuer's signing keys in the background, a process called automatic JWKS polling (JWKS stands for JSON Web Key Set). The Claude API describes the status of that polling for a federation issuer with the `FederationIssuerPollStatus` object. Its fields summarize the most recent fetches, which lets you monitor the health of the issuer's JWKS endpoint. The object belongs to the Federation Issuers part of the API, whose endpoints live under `/v1/organizations/federation_issuers`.